On the sprint board of an irrigation-planning app sits a card: "Have Anthropic encrypt our Claude data with our own key." The developer estimated an afternoon, assuming that any organization could simply start.

One prerequisite is missing from that estimate. On Claude Platform, an organization must have access to customer-managed keys (keys held in its own AWS KMS, Google Cloud KMS or Azure Key Vault) before it can use them. Access comes through Enterprise Frontier Safeguards (EFS), which is in beta, or through Enterprise Data Controls.

With EFS, the developer follows the "Get access" part of setting up Enterprise Frontier Safeguards on Claude Platform. If the company doesn't want EFS, it contacts its Anthropic account team, and it can also apply for Enterprise Data Controls. Once access is in place, an Organization Admin attaches the key.